**Q: If nobody picks a model anywhere for a Claude Tag Slack channel, Claude falls back to some default, yes?**

Yes. When no settings level sets a model, Claude uses the product's default model. When one or more levels do set it, the nearest settings level that sets it decides.

The Anthropic Terraform provider exposes this as `settings.model`, a read-only string on the `anthropic_beta_claude_tag_slack_channel` data source. The value is either a model identifier or the name of a model line, so code that reads it should expect both forms. By default the data source shows only what the channel itself stores. Setting `include_inherited` to `true` shows what applies in the channel after the levels above it are counted.